To confirm what TRES Finance actually sent to an enterprise resource planning (ERP) system, as opposed to previewing it beforehand with ERP Pre-Sync, the tres-report-advisor skill of the TRES Finance plugin for Claude Code recommends ERP Post-Sync. That report sits in the ERP Reports category under API type `POST_SYNC_JOURNAL`. Sync Status, ERP Document Number and Error Message are among the 8 columns on its only tab, raw_data, together with TX Hash, Date, Debit/Credit Account and Amount.